**Is there a setting that makes Claude take more care over a file, like an interactive PDF form?**

There are two optional ones. You can raise the effort level in Claude's model menu, or you can turn on thinking if the model you've selected has that toggle. Either choice gives Claude more time to think through the request and produce a high-quality file, such as an interactive PDF form with fillable fields.

Check your model first if you're looking for the thinking toggle, since it's only there when that model offers it. Neither setting is required to create a form. The required context is your brand materials and style preferences, which let Claude match color, text or layout.